Connected over SSH to a remote server with no desktop, a developer is prototyping a tool that turns amateur weather-station readings into plain-language forecasts with Claude. She wants to sign in with her account rather than paste a key, but nothing on that host can open a web page.

The `ant` CLI, the command-line tool for the Claude API, has a flag for remote hosts without a browser:

```sh
ant auth login --no-browser
```

Rather than launching a browser, `ant` prints the authorize URL. She completes the authorization at that URL and gives the resulting code back to `ant` in the terminal. Like a normal login, this stores an OAuth profile holding a short-lived token, which later `ant` and SDK calls use. The flow is still interactive and meant for development. Unattended CI jobs, servers and containers should use Workload Identity Federation.